A junior designer at a small agency has worked out every option for a banner and now needs her account manager to look at exactly that version before anything is ordered. Retyping the choices into an email invites mistakes.

The Print.com connector for Claude can generate a shareable selector URL for a configured product, a web link that points to the product with its options set. It is the same link that the Print.com website uses, and Print.com intends it for passing to a colleague or customer. The designer asks Claude for a link to her configured banner and forwards it. The connector, published by Print.com BV, includes the tool `get_product_share_url`.